An economics professor keeps reordering the middle of her Intro to Macroeconomics course and wants to see the whole structure at once. A Claude Academy example covers this exact case. With the syllabus attached and a question about which topics depend on which, Claude lays the weeks out by tier and draws arrows between topics such as Supply & demand, GDP & national income, Unemployment, Aggregate demand, Aggregate supply and AD-AS equilibrium. Each week carries one of three tags: locked, moderate or flexible. Locked weeks appear in one color and movable weeks in another. She can ask Claude the same question about her own syllabus, treating the tags as Claude's reading and checking them against her course before she changes anything.